Identity systems built for human users have trouble accommodating AI agents, which often run with service accounts or elevated privileges, and Anthropic's "Zero Trust for AI Agents" guide says the mismatch leaves exploitable gaps. In one such gap, a worker agent meant to have limited rights receives the full access context of a high-privilege manager agent, because the manager delegated a task without least-privilege scoping. The guide's term for this failure is unscoped privilege inheritance.